**Which Google Cloud role should I request so I can configure EFS, and is the role enough?**

Request `roles/claude.admin` on the Google Cloud project whose organization will use Enterprise Frontier Safeguards (EFS, in beta). The role alone isn't sufficient for setup on Claude Models on Google Cloud (Anthropic managed). Your organization also needs access to EFS, and getting that access can change settings that you can't change back, so review its effects first.

A third requirement depends on encryption. If you want to use your own key, customer-managed keys must be turned on for the organization. Your own key is optional, and a workspace without one uses an Anthropic-managed key.